**Check prompts and tool calls** and **Validate tool calls** are two Inference hooks switches for Claude Enterprise organizations, both on by default. The first sends each prompt to the AI security server that returns allow or deny verdicts. The second adds the tool calls in each of Claude's responses and waits for the server's verdict before they run. **Validate tool calls** depends on the first switch: while **Check prompts and tool calls** is off, it shows as off and can't be changed.